**Why an Eval Hill-Climb Stalls**

Hill-climbing is the practice of improving a Claude-powered app against a fixed eval in rounds: run the eval, analyze the failures, apply a change, and run again. The thing being edited, such as a body of content the model draws on, is called the artifact. Cases are divided into a train split, whose transcripts are read while iterating, and a test split, whose score measures the result.

The loop rests on an assumption that is easy to miss: every failure is the artifact's fault. While easy content gaps remain, adding the missing material moves the score. After those gaps close, a growing share of the leftover failures trace back to the grader, to the harness that runs the cases, to how the artifact is organized, or to ordinary variance. Writing more content does nothing for any of those.

A stall has a recognizable signature. For two or three rounds in a row, changes that ought to have helped leave the test score inside the noise band, the range within which a score difference cannot be told apart from chance. At that point content iteration pauses, and one round goes to sorting failures by root cause.

The sorting is done by a fresh analyzer subagent, isolated in the same way as the analyzer of an ordinary round. It takes every failure still left in the train split and reads each transcript far enough to assign one of five buckets:

1. Artifact gap
2. Grader disagreement
3. Harness / infra
4. Structural
5. Variance

Each bucket calls for a different response, and only the first is answered by another content round.